A 3D printing shop takes jobs through a chat assistant built on the Claude API. Before launch, the developer listed three doubts about the job tool: would Claude know when to add a finish, how to write dimensions, and how to group several parts?

The `input_examples` field of a tool definition addresses all three. Its entries sit in the prompt beside the schema, and their patterns show Claude when to include optional parameters, what formats to use, and how to structure complex inputs.

```json
"input_examples": [
  {"parts": [{"file": "bracket.stl", "size": "40x20x5mm"}]},
  {"parts": [{"file": "gear.stl", "size": "30x30x8mm"},
             {"file": "axle.stl", "size": "6x6x50mm"}], "finish": "sanded"}
]
```

Here `finish` appears in only one entry, `size` follows a consistent format, and `parts` is a list of objects. Both entries must be valid against the tool's `input_schema`, and an example with nested objects adds about 200 input tokens.